**Write-only: a property of Claude Managed Agents vault credentials**

Vault credentials in Claude Managed Agents are write-only. A vault is the store for secrets that sessions use, and `vaults.credentials.create()` puts a credential into it, such as the one for an MCP server that an agent declares. Write-only means the secret value goes in and is used on the agent's behalf, but it cannot be read back out of the vault afterward.